**Q: If I add a plugin to `sha-exempt`, the validator stops caring about its SHA entirely, doesn't it?**

Not entirely. In the `validate-plugins` action from anthropics/claude-plugins-community, `sha-exempt` names plugins that are allowed to omit `source.sha`. That relaxes invariant I5, the rule that every external source has a 40-character lowercase hex `sha`. The exemption covers leaving the field out, and a malformed SHA still fails. The input defaults to `""`, so no plugin is exempt unless you name it. The README also says to pair the list with the same list on `bump-plugin-shas`, the companion action in that repository that discovers stale external SHAs and opens a pull request.